`ZoomVideoSDKSessionContext` holds the join settings in the partner-built Zoom plugin's Video SDK Linux bot example. The bot names the session and itself, supplies a JWT token, connects audio unmuted and leaves local video off. For headless operation it also assigns a virtual audio speaker before calling `joinSession`.

```cpp
ZoomVideoSDKSessionContext ctx;
ctx.sessionName = "my-session";
ctx.userName = "Linux Bot";
ctx.token = "jwt-token";
ctx.audioOption.connect = true;
ctx.audioOption.mute = false;
ctx.videoOption.localVideoOn = false;

// For headless
ctx.virtualAudioSpeaker = new VirtualSpeaker();

IZoomVideoSDKSession* session = sdk->joinSession(ctx);
```